Fatima's slide-theme assistant worked well when Claude asked about color schemes: every choice showed a sample. Then Claude asked "Overwrite the existing theme?" and her rendering code crashed because there was no sample to display.

This is expected in the TypeScript Claude Agent SDK. Setting `toolConfig.askUserQuestion.previewFormat` lets Claude attach a `preview` field to options of `AskUserQuestion`, its clarifying-question tool, but it doesn't guarantee one. Claude includes `preview` where a visual comparison helps, such as layout choices and color schemes. It omits the field where one wouldn't, such as yes/no confirmations and text-only choices.

The fix is to check for `undefined` before rendering. Here `input` is the argument passed to her `canUseTool` callback, and `renderPreview` is her own function:

```typescript
for (const q of input.questions) {
  for (const opt of q.options) {
    if (opt.preview !== undefined) {
      renderPreview(opt.preview);
    }
  }
}
```